Hoping to wake up to a finished pull request, the founder of a houseplant subscription shop plans to leave a coding agent alone overnight to fix reasoning loss in her Claude Sonnet 5.5 shopping assistant.

An unattended run won't complete this job. Claude Sonnet 5.5 has preserved thinking, so the Claude API checks replayed `thinking` blocks against the system prompt, tools and earlier messages, and the migration workflow for finding harmful edits is interactive by design. Capturing real request bodies, picking a test slice and running each live replay all need her involvement or approval as the owner of the harness.

One question is hers alone: which edits are deliberate. The code may show that a pinned care guide is rewritten every turn, but only she knows whether the product intends that. The agent can draw what it can from her request and the repository, then bring her the open questions.